A `404`, or the `400` error tied to model-specific data retention requirements, is what a request to a covered model returns from the eligible customers' workspace until zero data retention (ZDR) access is on. Enabling 30-day retention there is the wrong fix. A persistent error, or a workspace that has standard retention, is a matter for the Anthropic account team. This single request is the ZDR access test on the Claude API, Claude Platform on AWS, and Claude Models on Google Cloud (Anthropic managed).